A product analyst on a Max plan uses Claude Code on her Mac to pull weekly numbers through an MCP server, the kind of connection that lets Claude Code call outside tools. She would like to see a picture of the trend, and a colleague on Linux finds pictures appearing unasked and would rather have plain results.

Both are dealing with easel, a built-in mod added in Claude Code 2.1.330. Easel draws charts in two cases: when someone asks for one, and automatically under MCP metrics results. It runs on macOS and Linux, on Pro and Max plans and, where available, on Team and Enterprise plans.

The analyst can simply ask for a chart. Her colleague can open `/config` and turn automatic charts off there.